**`kubectl apply` and `--from-literal` with the self-hosted Agent Proxy key**

`kubectl apply` and the `--from-literal` option are both ruled out for writing Claude Code's self-hosted Agent Proxy key into a Kubernetes Secret. Each leaves the value somewhere extra. By default, `kubectl apply` copies it into an annotation, while `--from-literal` places it on the command line. The warning extends to any private key, not just the proxy key. Pipe the key into `kubectl create secret generic` with `--from-file=agent-proxy-key=/dev/stdin` instead.